The head of an analyst team is tired of intake documents that arrive with different headings each time and with unexplained blank fields. She asks whether the advisors' new tool produces a consistent layout.

In Anthropic's Claude for Financial Advisors plugin, the prospect-intake skill directs Claude to read each output's template in the skill's `templates/` folder before writing that output. Examples are `templates/prospect-summary-template.md` and `templates/analyst-handoff-template.md`. The template serves as the document's skeleton, and Claude is to keep its section headings and line labels exactly as written. Every field gets filled. Where no file provided showed the data, the field reads "— not shown on file provided" instead of being left silently blank. For her team, an absent cost basis is therefore meant to appear as that marker under the usual label.